**What "[Reply cut off at the max_tokens limit]" means in the TypeScript MCP client**

Output ending in "[Reply cut off at the max_tokens limit]" tells the user of the Model Context Protocol's TypeScript tutorial client (SDK 2.0.0 or higher) that the answer is incomplete. The client makes no further Messages API request for that query. For `claude-haiku-5-5`, the model this client uses, `max_tokens` caps thinking plus the reply, and the client sets it to 10000.

```typescript
finalText.push("[Reply cut off at the max_tokens limit]");
break;
```

`processQuery` runs these two lines when `response.stop_reason === "max_tokens"`.